"Pricing basis" covers three choices in a Claude cost-reduction search: which price sheet applies, whether cost is cache-adjusted, and whether rates are promo or standard. The search locks and states these choices up front, since a single run's reported cost can diverge severalfold across bases. Cached input bills below fresh input, so cache-adjusted and flat accountings pull apart quickly when cache rates are high.